After Yusuf, an IT administrator, starts masking a `project` URL parameter, one of his rules begins matching requests for the approved project too. Another rule, which only asks whether the parameter is there, acts as it always did.

Both results follow from how the self-hosted Agent Proxy redacts. With `project` listed in `SELF_HOSTED_AGENT_PROXY_REDACT_QUERY_KEYS`, Anthropic's check sees `redacted-by-agent-proxy` in place of the real value. A Claude Tag bundle rule written with `!=` or another negated test therefore matches every request that has the redacted parameter. A presence check, a rule that tests only whether the parameter exists, behaves as before. Headers redacted with `SELF_HOSTED_AGENT_PROXY_REDACT_HEADERS` affect rules in the same two ways.

Because his negated rule compares the value, Yusuf removes `project` from the list in the proxy's systemd service file or pod spec and restarts the proxy.